Having the right sales materials ready before a rep opens the app is called proactive preparation. "The next piece is to actually create those for you automatically, so that they're just prepared for you when you need them," said CTO Nikhil Mathew. He presented this as a coming step, one opened up by the ability to one-shot assets (produce them in a single attempt) in a customer's visual language. The company planning it was Mutiny.